**Q: If Greptile's agent picks its own path, couldn't it just skip some files in a big PR?**

Greptile guards against that. Its reviewer investigates autonomously, but the company uses hooks, a feature of the Claude Agent SDK, to add determinism at the points where it matters. For code review, the hooks ensure that every file in a pull request gets examined, so file coverage does not depend on which leads the agent chooses to follow. Anthropic's case study on Greptile describes this guarantee as essential for enterprise customers, who need coverage that is thorough and consistent.